**Worked example: overall confidence in a Brand Voice guideline**

The Brand Voice plugin, made by Tribe AI for Claude Cowork, rates each section of a generated brand guideline High, Medium or Low and then combines the ratings into a weighted average. High converts to 1.0, Medium to 0.6 and Low to 0.3. The weights are Voice Attributes 30%, Messaging Framework 25%, Tone Matrix 20%, Terminology 15% and Language Patterns 10%.

The methodology's own example runs as follows:

- Voice Attributes, High: 1.0 x 0.30 = 0.30
- Messaging, Medium: 0.6 x 0.25 = 0.15
- Tone, Medium: 0.6 x 0.20 = 0.12
- Terminology, High: 1.0 x 0.15 = 0.15
- Language, Low: 0.3 x 0.10 = 0.03

These add up to 0.75, which the example labels Medium-High confidence. The aggregate thresholds are 0.85–1.0 for High, 0.60–0.84 for Medium and below 0.60 for Low, so 0.75 lies inside the Medium band.

Different rules apply when guidelines come primarily from conversational sources and no AUTHORITATIVE documents are available. Language Patterns rises from 10% to 20%, with the 10% subtracted from Voice Attributes, leaving it at 20%. Voice Attributes derived from 5+ transcripts count as Medium rather than Low, and a Messaging Framework built on consistent patterns across 5+ calls counts as Medium.

Suppose such a guideline has Language Patterns at High and the other four sections at Medium. The contributions are 0.12 for Voice Attributes, 0.15 for Messaging Framework, 0.12 for Tone Matrix, 0.09 for Terminology and 0.20 for Language Patterns, totalling 0.68, or Medium. Its metadata carries the note: "Guidelines generated primarily from conversational sources — team review recommended to formalize."